**Q: First time contributing to anthropic-sdk-python. If I just run the test script, it won't send requests to the real Claude API, right?**

Right. Nothing in a default test run of the anthropic-sdk-python repository calls a real endpoint. The repository does contain live tests, meaning tests that call real endpoints, but they are skipped unless you opt in. By default, `./scripts/test` starts a Steady mock server on port 4010, unless `TEST_API_BASE_URL` is set.

To run the live tests, set `ANTHROPIC_LIVE=1`:

```sh
ANTHROPIC_LIVE=1 ./scripts/test
```

Without that variable, the live tests stay skipped.